To get Claude Desktop on third-party (3P) running on a network that can't reach `downloads.claude.ai`, first confirm that the devices meet the system requirements. A connected machine fetches the installer, and on Linux it also fetches the signature so that the package can be checked. Automatic updates are then switched off, and the model catalog is either disabled or mirrored. Last, your normal software-distribution process carries the file across the network boundary. These four steps make up the deployment of the offline installer.